**Warnings missing from stderr in background or JSON runs of Claude Code**

A Claude Code run that uses `--output-format json` or `stream-json`, or that is a background session, prints neither the "Denying Bash also turns off the PowerShell tool" warning nor the warning about a `Bash` allow rule with a wildcard before the rest of the command on stderr. Both are sent to the debug log instead. To read them, run with `--debug` and open `~/.claude/debug/<session-id>.txt`.